A regional brewery tracks kegs with a fifteen-year-old inventory program whose deposit rules nobody fully remembers. The one developer on staff wants an assistant that can work out the logic behind the old code and then rewrite it module by module over many steps.

Coding and reasoning are both areas where current Claude models excel, so the job suits the Claude API. Claude Opus 5.6 (`claude-opus-5-6`) is meant for long-running agentic coding and knowledge work, and it is the starting point for most workloads. If the developer's evals (tests of output quality) on Claude Opus 5.6 at higher effort still fall short, Claude Fable 5.2 (`claude-fable-5-2`) is the model for demanding reasoning and long-horizon agentic work. An organization that uses zero data retention should check the data retention requirements before choosing either of these two models.